`Mail.Read`, `Mail.Read.Shared`, `Calendars.Read` and `Calendars.Read.Shared` are Default read permissions of the Claude Desktop Microsoft 365 connector in Claude for Government. `Mail.Read` lets Claude read the signed-in member's mail, and `Mail.Read.Shared` covers that mail plus mail in mailboxes shared with the member. `Calendars.Read` lets Claude read the member's calendar events. `Calendars.Read.Shared` reads events on the member's calendars and on shared calendars, and it also lets Claude find free meeting times.